**After a conditional triage, I can roll right into the impact assessment without starting over, can't I? And if I'm busy, do I lose my chance?**

You can continue directly, and nothing is lost by waiting. The use-case-triage skill in the ai-governance-legal plugin (anthropics/claude-for-legal) tells Claude always to close a CONDITIONAL result by offering to start the AI impact assessment. On a yes, Claude loads the `aia-generation` skill in the same conversation and passes along the use case description and the governance tier already determined. If you decline or don't respond, the triage result stands as a standalone output. The assessment can be run at any time with:

```
/ai-governance-legal:aia-generation [use case]
```